Deciding which customers to see and when is a task Badger Maps says its AI can take over for field sales reps. By the company's account in the Claude marketplace listing for Badger Maps (Standard), Badger AI looks at a rep's accounts, ranks stops using opportunity size, follow-up status and the date of the last visit, and lays out a full week that fits around existing calendar meetings. The feature that does this is named the AI Route Planner.